**Q: Two projects here. One is a Claude Managed Agents agent that does quick lookups; the other is a tool loop we wrote ourselves. Do async tools in Managed Agents make sense for either?**

For neither, as described. Async tools in Claude Managed Agents (beta) let the agent keep working and answering messages while its tool calls run, which helps when a call lasts minutes. When all of an agent's tool calls are short, as with your lookup agent, a session without async tools is simpler.

Your second project runs its own tool loop, so the feature to look at is async tools on the Messages API rather than async tools in Managed Agents.